**An auditor wants a list of every control that somebody attested as Failed. Which `attestation` value do I search for in the Compliance API Security posture response?**

There is none to search for. `GET /v1/compliance/organizations/{organization_id}/security_posture` never returns an attestation with the value Failed (`control_failed`), whatever the kind of control, so the `attestation` field stays `null`. While such an attestation is in effect, you see only its result:

- Manual control: `status` and `rating` are both `failed`.
- Automatic control whose check passes: `status` and `rating` are both `failed`.
- Automatic control whose check already fails: the `status` that the check gives is kept, and `rating` is `failed`.

For the attestations themselves, use the Activity Feed, which also records the kinds that this response leaves out.